`$client->beta->sessions->events->streamStream()` is the first call a PHP application makes when it reconnects to a Claude Managed Agents session mid-run. The open stream buffers incoming events, so the application can list the session's past events next, record their IDs in a dedupe set, and tail the live stream last. The call needs a streaming Guzzle transporter, because PHP's default buffered PSR-18 client never returns for the open-ended event stream.

```php
$streamingClient = new GuzzleHttp\Client(['stream' => true]);

$stream = $client->beta->sessions->events->streamStream(
    $session->id,
    requestOptions: ['transporter' => $streamingClient],
);
// Next: list history. Then: iterate $stream.
```